**Q: Can Claude tell me which marketing channels are working, or does it only summarize the numbers?**

It goes further than a summary. In the Claude Academy task "Analyze campaign performance," Claude analyzes campaign performance data to identify your best and worst performing channels. It then gives specific budget reallocation recommendations for next quarter.

So you get two results from the same analysis: a view of which channels sit at the top and bottom, and concrete suggestions for moving money between them. If you are planning next quarter's spend, bring your campaign data to Claude and ask for both the channel comparison and the reallocation advice.